**Uses for a second identity provider in Claude**

A second identity provider (another SSO application connected to a Claude parent organization) suits three situations. For testing, admins can put Okta Preview on a sandbox domain such as northwind-sandbox.com and leave sign-in for northwind.com untouched. After an acquisition, the acquired company can keep its own identity provider on its own domain. For a staged migration, the new identity provider is connected alongside the old one, each domain moves when it's ready, and the old one is then deleted. The feature is in beta for parent organizations enrolled in centralized management, on Enterprise plans and Claude Platform.